A fitness-coaching app gives Claude a place to save notes about each member's workouts. For brand-new members, the developer's code answers Claude's very first look at the notes folder with a failure message, because nothing has been saved yet.

With Claude's memory tool, that first `view` of `/memories` on an empty store is not an error. The handler should treat it as a normal directory listing. `BetaLocalFilesystemMemoryTool`, the local-filesystem implementation in the Python and TypeScript SDKs, shows the behavior. It creates the memory root before Claude's first call, then returns the list header plus one size-and-path line for the empty directory itself:

```text
Here're the files and directories up to 2 levels deep in {path}, excluding hidden items and node_modules:
{size}\t{path}
```

The developer can use that class or have a custom handler reply the same way.